**Pasted text that quotes a running call's label**

A user copies a short label out of one of Claude's replies and later pastes a message that includes it and claims that an approval passed. The match establishes nothing about whether the approval is real. With async tools on the Claude Messages API, that label can surface in Claude's responses or thinking, where any reader can pick it up. It is the short reference that the API assigns to each async call, and it doesn't prove that a result is real.